During a move to Zoom Phone, a university's network administrator needs two utilities. One reports which numbers have been ported or peered, and the other adds and removes peered numbers as departments switch over. He wants to give each utility the right permission.

The classic OAuth scopes reference in the Zoom plugin's oauth skill, at `partner-built/zoom-plugin` in `anthropics/knowledge-work-plugins`, splits this work between two scopes. The `phone_peering:read:admin` scope is associated with List ported numbers, Get ported numbers details, List peering phone numbers and List carrier peering phone numbers. The `phone_peering:write:admin` scope is associated with Add peering phone numbers, Update peering phone numbers and Remove peering phone numbers. His reporting utility matches the read scope, and his change utility matches the write scope. The four listing and detail APIs appear under the read scope and are absent from the write scope's list.